Calls made for one hotel chain start coming back refused on a Friday night, while every other client of the same travel-itinerary assistant works normally. The assistant runs on the Claude API, and its maker offers Enterprise Frontier Safeguards (EFS) to business clients. Until now, the on-call engineer has treated errors in the logs as the only signal that something changed for a client.

One cause worth ruling out is a withdrawn approval. Onboarding a customer to EFS is not permanent: Anthropic can take the approval back, and it can then refuse that customer's requests in a workspace that has EFS turned on. A team that waits for failures learns about this late. Regular checks after onboarding surface the change sooner, so the engineer adds a scheduled job that retrieves each hotel chain's user profile and reads its `programs.efs` field.